**We keep getting the same small complaint, and each ticket is minor. Am I right that the repetition itself is worth raising?**

Yes, according to the ticket-triage skill in Anthropic's customer-support plugin. Its best practices advise flagging patterns: "if you're seeing the same issue repeatedly, escalate the pattern even if individual tickets are low priority". What gets escalated is the recurring issue as a whole, so the low rating of each ticket is no reason to stay quiet. A cosmetic glitch, for instance, fits the skill's P4 (Low) level as a single report, yet its repeated appearance should still be escalated. The skill also lists multiple customers reporting the same issue among its triggers for automatically bumping priority up.